**Seeing who has asked for a higher spending cap**

Marta administers her company's Claude organization. Colleagues keep messaging her to ask whether their request for a bigger budget was noticed, and she tracks these asks in a spreadsheet that is always out of date.

The Claude API has a call that replaces the spreadsheet: List Spend Limit Increase Requests, found in the beta organization part of the API reference. A spend limit increase request is a member's request to have their spend limit raised. Marta sends:

```
GET /v1/organizations/spend_limit_increase_requests
```

The endpoint lists the organization's spend limit increase requests with the most recent first, so the newest asks sit at the top of the result. Requests whose requester is no longer a member are excluded, so her list may be shorter than the old spreadsheet.